**When the agent eval suite runs and what it gates**

The agent eval suite in Anthropic's AI-native SDLC playbook, a set of real tasks with acceptance checks, runs non-interactively in CI on a schedule and on any change to CLAUDE.md, skills or hooks. The playbook's reasoning is that this configuration steers the agent and deserves the regression testing that code gets. A pass-rate threshold is enforced as a merge check, and a skill change that drops the pass rate gets reviewed before it merges. Runs are logged so results can be compared over time, and the team owning the configuration change approves it.